What does a Claude model cost, how does its ID work, and what is its lifecycle status? A team deciding whether to stay on Claude Fable 5.1, a legacy model, or move to Claude Fable 5.2 could ask all three. Cost is answered on Pricing, the ID question on "Model IDs and versioning", and status together with retirement commitments on "Model deprecations". The three Claude Platform pages share a location on platform.claude.com: each sits under the `/docs/en/about-claude/` path.